**New to endpoint work here. What do people lose if we clear the Claude Science desktop app's data directory, and will it log them out?**

The data directory is the folder where the now-closed Claude Science desktop app stores a member's content. Clearing it deletes their work, their custom connectors together with those connectors' sign-ins, and whatever keys and tokens they saved under **Settings > Credentials**.

Whether they're logged out depends on the folder's location. Sign-in tokens live in the default data folder (`~/.claude-science/`, or `%USERPROFILE%\.claude-science\` on Windows). When the data directory was set to a different folder, the member remains signed in after you wipe it. When it's still the default folder, you're wiping that folder too, which signs them out.